**Q: In the build-dashboard skill from Anthropic's knowledge-work-plugins repo, `renderKPI` always calculates a percent change, even when last period was zero, right?**

No. The function `renderKPI(elementId, value, previousValue, format = 'number')` in the data plugin's build-dashboard skill always sets the KPI card's headline text to `formatValue(value, format)`, where `formatValue` is the skill's number-formatting helper. The change is computed and displayed only when `previousValue` exists and is not zero:

```javascript
el.textContent = formatValue(value, format);

if (previousValue && previousValue !== 0) {
    const pctChange = ((value - previousValue) / previousValue) * 100;
```

With a value of 120 and a previous value of 100, the formula `((value - previousValue) / previousValue) * 100` gives 20. When the previous value is zero or missing, the block is skipped and the card's change element keeps whatever it already showed.